The session JWT exchange is the recommended way to give push access to sessions on a Claude Code self-hosted runner (public beta on Team and Enterprise plans). Your wrapper script trades the session JWT with your own token service for a short-lived, least-scoped token based on the session's creator. Pair it with an ephemeral per-session container, which requires `--capacity 1`. This replaces baking long-lived or broadly scoped push credentials into a shared image, where every session the image runs could use them, whoever started it. Behind a self-hosted Agent Proxy, the exchange needs a runner that registers directly.